State filing requirements and due dates can change, so a deadline table compiled from public information may fall out of date after it is built. For that reason, users of Anthropic's Corporate Counsel plugin (corporate-legal) are told always to check each deadline with their registered agent or the relevant Secretary of State before relying on it for compliance purposes. The warning covers the reference table in the entity-compliance skill, which captures publicly available requirements as of the skill's build date.